**`get_file_info(client, file_id)` in the cookbook's `file_utils` module**

`get_file_info` is a Python helper from the Claude Cookbook's local `file_utils` module. Given the Anthropic client and the ID of a file generated through the beta Skills feature, it returns metadata under the keys `filename`, `size` and `created_at`. The Skills tutorial (October 14, 2025) guards the lookup with `if info:` and divides `size` by 1024 to show kilobytes:

```python
for file_id in file_ids:
    info = get_file_info(client, file_id)
    if info:
        print(f" Filename: {info['filename']}")
        print(f" Size: {info['size'] / 1024:.1f} KB")
        print(f" Created: {info['created_at']}")
```